Building the outbound firewall rules for a new fleet of build machines, network engineer Colm reaches a wildcard entry, `*.frame.claudeusercontent.com`. These machines run Claude Code sessions for backend refactoring, nobody there uses the Artifact tool, and he'd rather maintain one rule fewer.

On a self-hosted runner, the process that executes Claude Code cloud sessions on your own hosts, `CLAUDE_CODE_DISABLE_ARTIFACT` handles both sides:

```bash
export CLAUDE_CODE_DISABLE_ARTIFACT=1
```

At `1`, it disables the Artifact tool in sessions and drops the `*.frame.claudeusercontent.com` egress requirement. It applies regardless of the organization's admin setting, so sessions on these runners lose the tool even if an admin has it enabled. The variable is unset by default and is read from the environment only. Self-hosted environments are in public beta on Team and Enterprise plans.